**`drop_block_probe.py`: two safeguards on outgoing requests**

`drop_block_probe.py` is a Python script that replays captured Claude API requests to test preserved thinking, the check that ties thinking blocks to their conversation on models such as Claude Opus 5.5 and Claude Fable 5.1. It adjusts requests in two protective ways. By default it caps `max_tokens` at 16, because the API reaches its verdict before the first output token. It also sets `tool_choice` to `none` on each request that declares tools, which blocks calls to server-side tools and to the harness's own tools alike.